**Q: Why does my `greet` skill show up as `my-plugin:greet` in the Agent SDK init message, and why is it listed under slash commands as well? Did it load twice?**

It loaded normally. In the Claude Agent SDK's system initialization message, skills that come from a plugin carry the plugin name as a prefix, so the `skills` list for a plugin called `my-plugin` reads `["my-plugin:greet"]`.

The `slash_commands` list shows plugin commands with that same prefix and includes plugin skills too. A typical value is:

```
["compact", "context", "my-plugin:custom-command", "my-plugin:greet"]
```

Here `my-plugin:custom-command` is a plugin command and `my-plugin:greet` is the skill appearing a second time. When your code searches either list, match on the prefixed name. The fields are `message.skills` and `message.slash_commands` in TypeScript, and `message.data.get("skills")` and `message.data.get("slash_commands")` in Python.